**A decision that has not appeared yet**

An owner of a Claude Enterprise organization approves a requested connector in claude.ai, and an API read made just afterward still shows the earlier state. This is possible behavior: recent decisions and block changes are not guaranteed to be visible immediately. The same holds for changes made by API call instead of in claude.ai. Reads in the Claude API's beta Connectors API, among them List Connector Requests at `GET /v1/organizations/connector_requests`, carry this caveat.